**Why didn't Impel just have its reps roleplay with each other or learn on real dealer calls? Seems cheaper than building an AI agent.**

Impel, which builds AI for automotive dealers, found problems with both options, according to Anthropic's case study. Roleplay in small groups of colleagues felt inauthentic, and practicing on live dealers put real relationships at risk. Slides and FAQ documents were not enough either. Britt DeJohn, Impel's SVP of Operations, put it this way: "People only really learn when they go and do the thing."

The cost of the old approach was time. Before Impel built its Claude-based roleplay agent, a rep needed 3 to 6 months, sometimes more, to get comfortable with a new product. During that stretch, reps pulled solutions engineers and sales leaders into conversations they could not yet carry alone.